**My app should only keep finished captions from a Zoom Video SDK session on Windows. How can my code tell which ones are done?**

Compare the message type. The live transcription example in the partner-built Zoom plugin, from Anthropic's knowledge-work-plugins repository, marks a caption as final when `getMessageType()` on the `ILiveTranscriptionMessageInfo*` equals `ZoomVideoSDKLiveTranscriptionOperationType_Complete`:

```cpp
msg.isFinal = (info->getMessageType() == 
               ZoomVideoSDKLiveTranscriptionOperationType_Complete);
```

Here `msg` is a `TranscriptionMessage` struct with the fields `speakerName`, `text`, `isFinal` and `timestamp`. The example copies every caption into one and passes it to a handler you supply through `SetMessageHandler`, typed as `std::function<void(const TranscriptionMessage&)>`. Your handler receives non-final captions too, so test `msg.isFinal` there before keeping the text.